A person who opens a Claude conversation that another user has shared and finds something problematic has two ways to tell Anthropic. Staying in the product, they can press the "report" button that appears on the shared content. Alternatively, they can fill in Anthropic's standalone reporting form. Neither choice narrows what can be flagged, since each one covers everything inside a shared Claude conversation.